**`max_tokens` while a server tool call is unrun**

`max_tokens` is one example of a `stop_reason` that is neither `pause_turn` nor `tool_use`. On the Claude Messages API, when a response ends with such a value and contains a server tool call or MCP connector call that has no result, an application using async tools doesn't append that response to `messages`. The two named values work differently: a `pause_turn` response is sent back with no `user` message after it, and a `tool_use` response is kept and its tool calls are answered.